Oneteam presents its Claude connector, which links Claude to the Oneteam Employee Experience Platform, as a fit for four uses. In the company's words, it is "perfect for onboarding new hires, keeping frontline teams informed, spinning up training, and turning platform data into clear reports." Oneteam adds that all of these tasks are done from the conversation with Claude.